**Q: My draft lesson plan is full of highlighted boxes, one for every tip to the teacher. What does the `k12-lesson-plan-creation` skill say about that for Word output?**

It keeps them scarce. On the Word path, where the skill (anthropics/k12-teacher-skills) renders `lesson.json` into Word documents, a `callout` marks the few moments a teacher must not miss. A lesson phase reads as plain script with at most one or two callouts. Teacher asides such as watch-fors and confer prompts are `labeled` or `instructions` blocks.

The academic standard is quoted verbatim once, in the target-standard callout. That callout is assembled from `shared`, the registry in `lesson.json` that holds `standard_code` and `standard_text`.